# The Claude GitHub App and its permission set

The Claude Code GitHub Action (`anthropics/claude-code-action`) runs Claude Code inside a repository's GitHub Actions workflows, and its setup includes installing the Claude GitHub App from github.com/apps/claude. That app does not belong to the Action alone. Every Claude feature that integrates with GitHub uses the same app, among them Code Review (automatic review on every pull request, with no workflow to write) and auto-fix for pull requests in cloud sessions.

A GitHub App carries one permission set for all of its features. The list shown at install time therefore contains entries that the Claude Code GitHub Action never uses.

| Access | Permissions |
| - | - |
| Read and write | Actions, Checks, Contents, Discussions, Issues, Pull requests, Repository creation, Repository hooks, Workflows |
| Read only | Administration, Dependabot alerts, Members, Merge queues, Metadata, Statuses |

This list is not fixed. It can change before the features that need a new permission arrive. Whenever the app asks for something it did not previously hold, GitHub prompts the account owner for approval. On an organization install, the prompt goes to an organization owner. Until that person approves, the installation continues with the permissions it already had.

Actions access illustrates the process. With read access, the app can look at workflow runs and their logs. With write access, it can also re-run workflows. A move from the first level to the second counts as a new permission, so GitHub asks the owner to approve it before the installation gains the ability.